`anthropic-efs-<RoleDigest value>-` begins the only `anthropic-efs-` role names that the bucket policy of an Enterprise Frontier Safeguards (EFS) S3 bucket lets through, and even then the role must be in the same AWS account and have no path. `RoleDigest` is the 20-character value that makes a stack's role names its own. Every other IAM role whose name starts with `anthropic-efs-` is refused. For that reason, a customer's own role that needs the bucket, such as the one that deploys the CloudFormation template, keeps `anthropic-efs-` out of both its name and its path.